When fallback models are configured and the user still sees a refusal, the first suspicion should be that the fallback did happen and the second model said no as well. With the Claude API's server-side fallback beta, which retries refusals on another model, this is the likeliest cause, and rewording the request is the remedy. Diagnosis begins with two response fields, `usage.iterations` and `stop_details`. The sign that a fallback model ran and declined is the presence of a `fallback_message` entry.